**Helping Claude use a custom tool well**

More information about a tool's nature and usage leads to better performance when Claude works with that tool, so a thorough explanation is worth writing. If some aspect of the tool's input JSON schema matters a lot, you can restate it in plain language for emphasis. The place for this text in a Claude Messages API request is the `description` field of the custom tool's entry in `tools`. The field can be omitted, but it is strongly recommended and should carry as much detail as you can give.